Olu is exposing PagerDuty incidents through an MCP server. They reach him as incoming webhooks, and he has no feed to ask for everything since a given point. The function he keeps trying to write for that has nothing to query.

The non-normative SDK guidance in SEP-3415, the MCP Events Extension (created 2026-10-05, status Final), covers push-only upstreams with no cursor-addressable change feed, whether events come by webhook, WebSocket, message bus or similar. The author declares the event with `emit_only=True` and omits the check function that normally looks for changes. In Python:

```python
@server.event(
    name="incident.created",
    description="Fires when a new PagerDuty incident is created",
    emit_only=True,
    input_schema={ ... },
    payload_schema={ ... },
)
class IncidentCreated:
    pass

async def on_pagerduty_webhook(payload):
    server.emit(Event(name="incident.created", data={...}))
```

Poll is then served from the SDK's in-memory ring buffer, which emitted events fill. A server restart invalidates its cursors, and events from the downtime cannot be recovered.